Streamlit, a Python framework, hosts the example customer support chatbot built with Claude: Python functions are called inside a Streamlit chat interface defined in a file named `app.py`, and the program is started with this command.

```bash
streamlit run app.py
```

That setup is a way to test deploying the code. Deploying Claude for a real-time support chatbot takes something more, namely an API service.